**Bundle Domain blocks and overrides in Claude Tag**

A Bundle Domain is an entry on a Claude Tag Bundle that allows or blocks requests in the sessions that can use the Bundle. It is managed through the beta organization part of the Claude API. A block set this way is not necessarily final: a Bundle attached closer to the channel can override it. Whether a blocked host stays blocked therefore also depends on the other Bundles attached nearer to the channel.